**Two ways to count input tokens**

Rafael's support bot reuses a long cached prompt on nearly every request. He wants to cap its workspace and has to pick between two input-token limits with similar names.

Set Workspace Rate Limits, in the Claude API's beta organization API, accepts both as a limiter `type`. They differ in how they treat cache reads, the input tokens read from the cache. `input_tokens_per_minute` counts every input token, cache reads included. `input_tokens_per_minute_cache_aware` does not count cache reads. On current models the organization's input-token limit usually has the cache-aware type, so choosing it usually measures the workspace the same way as the organization:

```json
{"limits": [{"type": "input_tokens_per_minute_cache_aware", "value": 40000}]}
```

Rafael posts this to `/v1/organizations/workspaces/{workspace_id}/rate_limits/{rate_limit_id}`. He would use `input_tokens_per_minute` only to make cached reads count as well.